**Q: Long coding jobs on Claude Sonnet 5.5 are eating our budget. What do we lose by going one effort level down, and can we get it back?**

You lose real accuracy. On long-horizon coding, Claude Sonnet 5.5 at `medium` effort scored about 7 points below its default, `high`, on Anthropic's SWE-bench Pro subset, for about 59% of the cost per task (2 runs each). On Anthropic's internal agentic-coding benchmark, the gap was 62.7% against 77.8% (1 attempt per task).

Re-running failures at higher effort turns that tradeoff back into a saving: run every task at the lower setting, then retry only the failed ones higher. This needs a dependable failure signal, such as tests, and each first-pass failure takes two runs' worth of wall-clock time.